**Claude Tag Slack workspaces can be read and updated, but not created or deleted, in the TypeScript SDK**

Code built on the Anthropic TypeScript SDK can list Claude Tag Slack workspaces (GET /v1/organizations/claude_tag/slack_workspaces), fetch one by ID, or change one (GET and POST on /v1/organizations/claude_tag/slack_workspaces/{id}). It has no method for adding or removing a workspace, even though Slack channels do have `create` and `delete` on `slackChannels`. The beta resource with these three operations is `client.beta.organization.claudeTag.slackWorkspaces`.

```typescript
const { slackWorkspaces } = client.beta.organization.claudeTag;

await slackWorkspaces.list({ ...params });         // BetaClaudeTagSlackWorkspacesPageCursor
await slackWorkspaces.retrieve(id, { ...params }); // BetaClaudeTagSlackWorkspace
await slackWorkspaces.update(id, { ...params });   // BetaClaudeTagSlackWorkspace
```